**Four mistaken beliefs about Claude Managed Agents events**

*"A terminated session is a failed session."* The `session.status_terminated` event says that the session has ended and can never be used again. It appears when a session completes and also when it ends in error, so counting these events does not count failures.

*"`session.updated` contains the whole session."* It holds only the fields that the update changed, and it fires when at least one field did change. Removing a budget yields `budget: null`. A client that overwrites its local copy with this payload loses every field that stayed the same. Spending is reported elsewhere: `session.usage` is a snapshot of cumulative usage and tracked list cost. When comparing cost with a budget, note that a budget's amount is in cents, so "500" is $5.

*"Thread status events prove that subagents are running."* The events `session.thread_status_running`, `session.thread_status_idle`, `session.thread_status_rescheduled` and `session.thread_status_terminated` mostly occur in multiagent sessions. However, the primary thread of a single-agent session emits `session.thread_status_idle` too, when it pauses at the session budget. That idle event carries a `stop_reason`.

*"Everything I send comes back on the stream."* Most of it does. The stream echoes `user.message`, `user.interrupt`, `user.tool_confirmation`, `user.tool_result`, `user.custom_tool_result` and `user.define_outcome`. Two cases produce no echo. A `user.interrupt` sent while the session is paused at its budget is accepted, ignored and never shown. A `user.tool_confirmation` for a call that closed first does not appear either.